# Practice set: Claude API features under Legacy zero data retention

Each exercise assumes an organization with a legacy zero data retention arrangement (Legacy ZDR) for the Claude API.

**1. A request gives Claude the `bash`, `text_editor` and `memory` tools. Does it stay inside the arrangement?**

Yes. All three are client-side tools on `/v1/messages`, eligible for ZDR (Legacy and the beta EFS ZDR) and also for HIPAA readiness. Bash and the text editor run in your own environment. The memory tool writes to client-side storage, where retention is under your control.

**2. Cache diagnostics carries the ZDR rating "Yes (qualified)". Is it permitted?**

It is. A qualified feature keeps a minimal, documented set of technical data, and it does not keep your prompts or Claude's outputs. For cache diagnostics, that data is a briefly retained fingerprint of cryptographic hashes and token-count estimates.

**3. A developer uploads a document through the Files API, which is rated "No". What happens?**

The upload is not blocked. Features rated "No" are stateful by nature: the Files API stores files, the Batch API stores jobs, and code execution runs in persistent containers. Using one is a choice to place that specific data outside Legacy ZDR, under the feature's own documented policy. Your Anthropic account representative is the contact for deletion options.

**4. Is every "No" feature allowed through in that way?**

Not where the feature's eligibility entry states otherwise. Message threads are an example: under Legacy ZDR and EFS ZDR alike, some requests containing `thread` are refused with a `400` `thread_unsupported_request` error. Sending the full conversation without `thread` resolves it.